A university sysadmin, Mei-Ling, looks after Mac, Windows and Linux lab machines, while a sister department manages its settings on the web. She is writing one rollout guide for Claude Desktop on third-party (3P) and keeps wondering what form each value should take.

The form depends on where the value goes. For configuration on the device, she writes strings in a macOS profile or the Windows registry: a boolean can be `"true"` and an integer `"3600"`, though the app also reads native booleans and integers there. The Linux file and a bootstrap response, which the app fetches from the organization's bootstrap server, take JSON values.

The sister department uses the Enterprise Admin Console on claude.ai and has three ways to set values: fields on the console's pages, an imported file, or JSON in an Admin API request.